**No account team: getting Claude Opus 5.6 covered by Legacy ZDR**

With no account team to ask, a Claude API organization needs another way to establish that its Legacy ZDR (legacy zero data retention) arrangement extends to Claude Opus 5.6. Already qualifying for Enterprise Frontier Safeguards removes the need for an application. Everyone else in this position submits one, and submitting alone changes nothing: coverage starts upon Anthropic's approval, which not every applicant receives. The place to apply is the Verification Portal.